The Anthropic managed version of Claude Models on Google Cloud is not the same thing as Claude on Vertex AI, which Anthropic's docs call "Claude Models on Google Cloud (Google managed)". Its feature availability is described on its own and not through the Vertex AI statuses. For example, web fetch is listed as not supported on Vertex AI, and that entry does not tell you the status of web fetch on Claude Models on Google Cloud (Anthropic managed).